**A button that doesn't say what it will do**

A property manager edits a tenant's contact details and hesitates over a button marked "Submit." She isn't sure whether it will save the record, send it somewhere or start some other process.

Anthropic's frontend-design skill, published in the claude-plugins-official repository, covers this case in its guidance on interface writing. It tells Claude to use active voice as the default. It also says a CTA, short for call to action, such as a button that prompts the user to do something, should say exactly what happens when it is used. The skill's example is "Save changes," not "Submit."

With that wording, the property manager reads the button and knows the result before she clicks: her edits will be saved.